**Q: `claude -p` feels slow to get going in my scripts. Any quick fix?**

Add `--bare`. With that flag, a non-interactive Claude Code run starts roughly 10× faster than it does by default. The default startup, for `claude -p` and for the TypeScript and Python SDKs alike, includes a search for local `CLAUDE.md` files, settings and MCPs. In non-interactive use you normally want to pass those in explicitly anyway, with flags such as `--system-prompt`, `--mcp-config` and `--settings`. A minimal example:

```
claude -p "summarize this codebase" --bare
```

The 10× figure is approximate and refers to startup. At present you have to request `--bare` yourself, since it isn't yet the default.